`items.currency` is a read-only String in the `anthropic_effective_spend_limits` data source of the Anthropic Terraform provider. It holds the ISO 4217 code of the organization's billing currency. Two other attributes of the same row take their unit from it: `amount`, the effective spend limit, and `period_to_date_spend`, the member's spend so far in the current period.

```hcl
data "anthropic_effective_spend_limits" "all" {}

output "currencies" {
  value = [for row in data.anthropic_effective_spend_limits.all.items : row.currency]
}
```